A developer deciding which Zoom Video SDK events to prioritize in a React Native app can work from a list of four categories: recording/transcription status; chat plus the command channel; changes in user, video, audio or share status; and sessions being joined or left, along with errors. These four are the prioritized events in the Event Handling Pattern example, a file in the partner-built Zoom plugin for Claude in the knowledge-work-plugins repository that Anthropic hosts on GitHub.